A team may want Claude to search a tool that the onboarding flow never suggested. Two routes exist: pick from the connectors offered in Settings > Connectors, or add a custom connector. The custom route depends on the organization allowing it. Both options extend enterprise search, the "Ask Your Org" project on Claude Team and Enterprise plans, beyond the small set of app connections that guided onboarding recommends.